**Q: How do I get rid of `Marketplace "<name>" is registered from an untrusted source` in Claude Code? And is it different if I'm the one who publishes the marketplace?**

Yes, the fix depends on your role. The error means the marketplace, a catalog of plugins, has a name reserved for official Anthropic marketplaces while its source isn't an `anthropics` GitHub repository.

As a user, remove it in your shell:

```shell
claude plugin marketplace remove <name>
```

Then add the marketplace again from the official `github.com/anthropics` repository.

If you publish a third-party marketplace that used the name before it became reserved, you have to give the name up, since only repositories from `github.com/anthropics/` can use it. Rename the marketplace and ask your users to re-add it from your source.